**The three triggers of `session.thread_created`**

Claude Managed Agents emits `session.thread_created` for three causes. In a multiagent session, a subagent thread was spawned. An advisor consultation started, in which case the thread name is `anthropic.advisor`. Or a workflow run created a thread. The event's `workflow_run_id` field singles out the last cause: it holds the run's id when a workflow run created the thread, and it is `null` on any other thread, including subagent and advisor threads.